**Per-zone tables in the floor-view setup**

The floor-view setup in Claude for Manufacturing's `daily-production-report` skill lists what it read from a floor plan as one table per zone or area, following the drawing's own order. Each machine gets a row with its label verbatim, its read mark (`clear` or `unsure`), its position in plain words such as "Cell B, upper left", and a proposed asset match. The match shows both spellings verbatim, for example `Haas VF4 #2` → `HAAS-VF4-02`, plus the reason: name, cell, or both. Candidates are drawn from the consolidated dataset's asset list rather than from memory of earlier runs.